**Worked example: preparing for a debate on the four-day work week with Claude**

Priya will argue in favor of a four-day work week. She wants Claude to build a debate simulator as an artifact, an interactive tool created in the conversation.

Her opening message gives Claude the topic, the arguments she has already met, the kind of tool she wants and the feedback she expects:

> I'm arguing for a four-day work week. So far I've heard that it cuts output and doesn't suit shift work. Create an interactive simulator where I defend my position, with performance feedback after each round. Show me the research brief first, then create the simulator.

The last sentence is deliberate. Getting the research before the practice tool leaves her time to understand the strongest opposing arguments before she must answer them.

Suppose her simulator follows the layout of the Debate Practice Simulator in the Claude Academy example. Once she finishes, its Analysis Phase shows a performance breakdown across all three rounds, a round-by-round history of each challenge with her response and its evaluation, and the opposition research brief.

She then continues the conversation to learn where her arguments fell short:

> Review my responses from the practice session. From each weak point you identified, explain: (1) why it was weak, (2) what assumption I made that was flawed, (3) show how a skilled debater would have exploited that gap, and (4) a stronger version of what I could've said.

For every weak answer, that request covers the cause, the faulty assumption, the risk and a replacement she can practice.